The investment-banking plugin in Anthropic's Claude for Financial Services drafts deal materials through five skills. strip-profile (`/one-pager`) makes one-page company profiles for pitch books. cim-builder (`/cim`) drafts Confidential Information Memorandums, or CIMs. teaser (`/teaser`) produces anonymous one-page company teasers. The remaining two have no slash command: pitch-deck populates pitch deck templates with data, and datapack-builder builds data packs from CIMs and filings.